**Hallucination in Claude: what the term means**

Claude, the AI assistant made by Anthropic, tries to be helpful when it answers a question. In that attempt it can occasionally give a response that is incorrect or misleading. The usual name for this behavior is "hallucinating" information.

Hallucination is a byproduct of some of the limitations that frontier Generative AI models have at present, and Claude is one of those models. The error is occasional, so a person using Claude should expect that it can appear from time to time.

Current events offer a clear illustration. A model like Claude learns from training data, and in some subject areas Claude might not have been trained on the most up-to-date information. When someone prompts Claude about a recent development in one of those areas, Claude may get confused. Consider a student who asks Claude for the latest news on a topic that has been changing quickly. If the newest information on that topic was missing from training, the reply may be incorrect even though Claude was trying to help.

Readers who want more background can visit Anthropic's research page at https://www.anthropic.com/research. It explains how Anthropic's technology works, and it presents Anthropic's research on developing models that are safer, steerable, and more reliable.